**Q: My web chart has a transparent background, and after I convert it with Pillow to send to Claude the background is solid black. What did I do wrong?**

Most likely you called a bare `.convert("RGB")`, which flattens transparent backgrounds to black. Transparency is common in web charts, so the Claude Cookbook's Python zoom tool handles it in `pil_to_base64()`, the function that turns a Pillow image into the base64 string for a Claude API image block. Any image that is not already RGB gets composited onto white, with its alpha channel as the paste mask (`PILImage` is `from PIL import Image as PILImage`):

```python
if image.mode != "RGB":
    rgba = image.convert("RGBA")
    background = PILImage.new("RGB", rgba.size, "white")
    background.paste(rgba, mask=rgba.getchannel("A"))
    image = background
```